To isolate one Slack user's Claude Tag (Claude in Slack) cost in the legacy Claude Enterprise endpoint `GET /v1/organizations/analytics/user_cost_report`, supply the Slack user ID, like `U0123ABCDEF`, rather than a claude.ai user ID, in `claude_tag_user_ids[]`. That filter skips non-Claude Tag usage and any Claude Tag usage not tied to a single user. To narrow by spend category instead, choose among `dm`, `engaged`, `monitoring`, `proactive` and `scheduled` in `claude_tag_categories[]`, which excludes uncategorized usage.